# Side by side: a Python job and a Ruby job that must keep thinking after a fallback

Two scheduled jobs send non-streaming Claude requests through the beta refusal fallback middleware, which retries refusals on other models. Both want the fallback model to think before it answers.

**Wiring.** Python uses `BetaRefusalFallbackMiddleware` and scopes the state with a block:

```python
state = BetaFallbackState()
with state:
    ...  # beta-namespace Create a Message call
```

Ruby uses `Anthropic::BetaRefusalFallbackMiddleware`, builds the state with `Anthropic::BetaFallbackState.new`, and attaches it to the call as `request_options: {fallback_state: state}`.

**Thinking is handled alike.** If the request has no `thinking` field, the retry runs on the fallback model's default. For Claude Opus 4.8 that default is no thinking. Both jobs therefore send `thinking: {"type": "adaptive"}` on the request.

**Entries decide what the retry keeps.** An entry that says nothing about a field leaves the request's value in place, which is how the adaptive setting reaches the retry. An entry value replaces the request's value, and `null` deletes the field. So an entry such as `{"model": "claude-opus-5", "thinking": null}` would strip the setting from that retry. The subfields of `output_config` are kept, replaced or removed one at a time by the same logic.

**Failures diverge.** When a retry returns an error, the Python job sees it raised. The Ruby job proceeds to the next entry, and if the final entry fails, it receives the refusal. Python code needs exception handling around the call, while Ruby code should look for `stop_reason: "refusal"` in that case.